# Prompt review: two drafts for Claude Tag

A project lead wrote two Slack messages for Claude Tag, the product that lets a team give Claude work by mentioning `@Claude` in a channel. A colleague reviewed them before they were posted.

## Draft 1

```text
@Claude every weekday at 5pm, post a project update and flag anything stale.
```

**Reviewer's comments.** The schedule is clear, but two things are missing. No format is named, and listing the sections in the prompt is what keeps every digest in the same readable shape. Spell them out: what moved today, what's blocked, and what's untouched. The word "stale" is also a judgment call. Replace it with a count, such as "hasn't been touched in three days", so that stalled work shows up without relying on anyone's feel for how long is too long.

## Draft 2

```text
@Claude keep an eye on this design review until it's done.
```

**Reviewer's comments.** The draft leaves "done" undefined. A prompt that chases an approval should state what done includes, because a comment on a review is a different thing from an approval. Suggested replacement:

```text
@Claude every weekday, check the design review discussed in this thread. If it's gone two weekdays with no reviewer reply, nudge them here; when an approval lands, post that it's done. Done means approved, not just commented on.
```

The rewrite says how often to check, sets two weekdays of silence as the trigger for a nudge, asks for a post once the approval arrives, and closes with an explicit definition of done.